**Comparison: what the human and Claude Code each contributed to the Feature Factory**

Michael Carpenter built the Feature Factory, a development system for Twilio applications, as a product manager rather than a software engineer. In Anthropic's customer Q&A he put the project at more than 1,000 commits over 90 days, 425 MCP tools, a published npm package and a Claude Code plugin. He denied that it succeeded because Claude Code wrote the code for him. The comparison below reflects his account, and the Q&A does not name the Claude model version.

| Area | Carpenter | Claude Code |
|---|---|---|
| Core contribution | Deep knowledge of Twilio's platform | Holding the entire codebase in context and reasoning across it |
| Operations | The Twilio CLI: deploying functions, purchasing numbers, managing infrastructure | The MCP server wrapping Twilio APIs: reading logs, sending test messages, checking call status, validating configurations |
| Review | Missed a check for a property's existence when the property was always present | Caught that the value needed checking, and pushed back with "this approach has three problems" plus codebase evidence |

The operations split follows a rule he set before writing business logic, "CLI is for humans. MCP is for agents," because CLI actions cost money, change production state and are hard to reverse.

Two phrases sum up his view of Claude's side. On pushback, he said it was not autocomplete but "a colleague with perfect memory and infinite patience." On tools, he called Claude Code more of a "cognitive amplifier" than a tool executor. His evidence was the 35 sessions when the MCP server was broken, which still produced 8 validated use cases, 31 documented architectural decisions, 7 specialized subagents and a published npm package. He added that working tools later enabled deep validation, which caught bugs manual testing never would have found.